Each scenario in an initiation report comes with an assessment of its probability. The three scenarios have different content requirements: specific triggers for the bear case, a detailed rationale for the base case, and specific parameters and catalysts for the bull case. The whole discussion runs 1,500-2,000 words. These checks come from the Quality Control Checklist for Initiation Reports in the initiating-coverage skill of Anthropic's equity-research plugin, published in the anthropics/financial-services repository.